Disk layout is the last open item for a tabletop game publisher's print-proof agent. The developer has one folder, `/work/files`, where the browser saves whatever it fetches, and wants Claude to pick attachments from that folder too.

With `file_upload`, the disabled-by-default member of Claude's browser use tool (`browser_toolset_20260801`) that sets files on a page's file input, that layout is unsafe. If the upload directory is also the browser's download directory, every file a page causes the browser to download becomes uploadable. Dropping the restriction entirely is worse: Claude writes upload paths while reading untrusted pages, so a malicious page could direct any file the executor (the code running browser calls) can read to a site the page controls.

The agent needs a second, dedicated directory on an allowlist, holding only this task's proofs. The executor resolves symlinks and `..` segments in each path and refuses anything outside it.